"Please don't use too many tokens" is the last line of the prompt behind a football scouting app's player-comparison agent. It gives the model no number to work with, and runs that pull many match records vary a lot in length.

A task budget gives Claude that number. It is an advisory token allowance for a full agentic loop, meaning all the work done in response to one user message without tool results, and it helps the model self-regulate on long agentic tasks. Four things draw it down: thinking, tool calls, tool results and output. The match records that the tools return count, just as the final report does.

With `claude-opus-5-6`, the developer adds this to the request, along with the beta header `task-budgets-2026-03-13`:

```json
"output_config": {
  "task_budget": {"type": "tokens", "total": 64000}
}
```

The feature is in beta, and the allowance is guidance that Claude paces itself by.